**Ideals plugin for Claude: which tools deal with projects and accounts?**

Six of the tools on the Ideals plugin's Claude marketplace listing fall into that group. Three concern the project itself: `create_project`, `close_project` and `cancel_closure_schedule`. The other three all begin with `get_`: `get_corporate_accounts`, `get_current_user` and `get_attributes`. Going by the names, the first trio covers opening a project, closing one and cancelling a scheduled closure, while the second trio retrieves corporate accounts, the current user and attributes. The plugin's stated purpose is to let you search, manage, and update your Ideals project from Claude, and these six are its project-level and account-level entries.